**Briefing: Registration Terms, Data Volume and Multiplicity in the FDA Clinical Protocol Template**

*Subject:* Section 3, Objectives and Endpoints, of `FDA-Clinical-Protocol-Template.md`, a template for NIH-funded Phase 2 and 3 drug and device trials that ships with the clinical-trial-protocol skill in Anthropic's anthropics/healthcare repository.

*Format.* The template asks protocol writers to present three things in a table: the study's objectives, its endpoints and a justification for picking those particular endpoints. Laid out this way, the protocol articulates how each selected primary or secondary endpoint connects to achieving the primary or secondary objectives and explains the choice.

*Vocabulary for ClinicalTrials.gov.* The template and the registry use different words. For registration and reporting, what the template calls Objectives aligns with Primary Purpose in ClinicalTrials.gov, and what it calls Endpoints aligns with Outcome Measures.

*How much data to collect.* The template's rule reads: "Data points collected in the study should support an objective or have a regulatory purpose." It draws a planning consequence from that rule. Teams should give careful thought in advance, prospectively, to the amount of data that the study's objectives require.

*Statistical adjustment.* Both primary and secondary endpoints should be adjusted for multiplicity, the statistical issue that arises when more than one endpoint is tested. One condition applies to secondary endpoints: if a claim is sought for them, the statistical plan for the multiplicity adjustment should be aligned with those objectives.

*Caveat.* The skill describes the protocols it generates as preliminary. They do not constitute an official FDA or IRB determination or approval, and they do not substitute for review by a professional biostatistician.